**Q: I'm logged in to Claude Code with my claude.ai account, but I also have `apiKeyHelper` configured. My claude.ai skills never appear in the terminal. Are the two connected?**

Yes. When the `CLAUDE_CODE_SYNC_SKILLS` environment variable isn't set, a Claude Code terminal session skips syncing the skills from your claude.ai account in these cases:

* A profile or federation credential ranks above your login.
* `ANTHROPIC_AUTH_TOKEN` is set.
* `CLAUDE_CODE_OAUTH_TOKEN` is set.
* `apiKeyHelper` is set.

Your `apiKeyHelper` is enough to stop the sync even though you signed in. This list applies to sessions without `CLAUDE_CODE_SYNC_SKILLS`. Other conditions, such as having no claude.ai credential at all or running in bare mode, block syncing with or without that variable.